The `group` field of a `BetaOrganizationRateLimit` entry, returned by the Claude API's beta endpoint `GET /v1/organizations/rate_limits`, tells which rate-limit group the entry's limits apply to. It holds one of six object types: `BetaOrganizationRateLimitModelGroup`, `BetaOrganizationRateLimitBatchGroup`, `BetaOrganizationRateLimitTokenCountGroup`, `BetaOrganizationRateLimitFilesGroup`, `BetaOrganizationRateLimitSkillsGroup` or `BetaOrganizationRateLimitWebSearchGroup`. A rate-limit group is either a model family or an API-surface category, such as the Message Batches API.